Kenji, an engineering manager at a game studio, is writing a short note proposing an automated pull request reviewer. His director's first question is how widely the tool has been adopted.

A figure is available on the plugin's own page. The claude.com marketplace listing for the Code Review plugin showed 438,525 installs. Kenji can quote that number as the install count displayed on the listing. To explain what people were installing, he can add the listing's one-line description: "Automated code review for pull requests using multiple specialized agents with confidence-based scoring." The plugin is run with `/code-review` on a PR branch, and the listing also has a "View source" link for the plugin source, which his team could read before deciding.